Lucía manages a small design studio. Her writers draft proposals in Claude.ai, her operations lead works in Claude Cowork, and one developer uses Claude Code. She hears that edited conversations can now trigger errors and starts planning a staff briefing on new settings.

No briefing is needed. The change is preserved thinking, a Messages API check that returns an error when the system prompt, tools, or messages before a thinking block were modified. A thinking block is the encrypted record of reasoning Claude may produce before answering. Claude Code, Claude Cowork, and Claude.ai handle these blocks for their users, so her team has nothing to change.

The integrations that may need adjustment are those built on the API, particularly ones that rewrite earlier turns through context compaction, injected system reminders, or tool changes mid-session.